`inference.provider: gateway` combined with `format: anthropic-messages` covers model gateways that accept Claude API requests but can't be served by the default provider of a self-hosted Claude Managed Agents server. That happens when the gateway issues short-lived tokens, wants its credential in another header, or names models with IDs of its own. The `url` is the entire Messages route and contains no `{model}`. The gateway's credential is configured separately, in `inference.credentials`.

```yaml
inference:
  provider: gateway
  gateway:
    url: "https://llm-gateway.example.com/v1/messages"
    format: anthropic-messages
    model_map:
      claude-opus-5-6: "corp-claude-opus"
```